Default model is a model setting in Claude Enterprise that sets the model new conversations start on. An admin can set it for the whole organization or for a custom role. Model choice has a direct effect on spend under usage-based billing, and the default shapes what most members run day to day. It is separate from Model access, the setting that decides which models are available at all.